**Reference card: vault operations from a `limited` cloud sandbox**

In Claude Managed Agents (beta, header `managed-agents-2026-04-01`), a vault holds credentials of types such as `mcp_oauth`, `static_bearer` and `environment_variable`. This card shows how Claude API calls on vaults behave when they come from a `limited` cloud sandbox. Errors not marked "already" or "later date" reach sandboxes in stages from December 14, 2026.

| Operation | Session's organization's key | Another organization's key |
| --- | --- | --- |
| Create or update an `mcp_oauth` credential, including a `refresh` block | 403, already | 403, already |
| Validate an `mcp_oauth` credential | 400, already | 400 or 403, already |
| Create an `mcp_oauth` or `static_bearer` credential, or update its `auth`, without `refresh` | 403, later date | 403 |
| Create an `environment_variable` credential or update its `auth` | 403, later date | 403 |
| Create or update a vault, or make any other credential create or update | 403, later date | 403 |
| Read or archive a vault or credential | Not affected | 403 |

"Any other" includes a change to only `display_name` or `metadata`. Field names vary by SDK: C# and Go use `Refresh`, `Auth`, `DisplayName` and `Metadata`, while Java and PHP use `displayName`.

With the session's organization's key, deleting a vault or credential is also unaffected.

**Warning.** Removal can succeed where creation fails. Once you archive or delete a credential it can't be used again, and doing so to a vault disables each credential inside it. Creating the replacement from the sandbox can fail with any key. To replace a vault or credential, make both the removal call and the creation call from your own machine, CI or servers.